The Git host of an airline's crew-rostering team is already on the allowed list as `git.example.com:8443`, yet the agent can't clone. Inside the data center, that name resolves to a private address.

Being allowed is only half of the setup on a self-hosted Claude Managed Agents server. `git.allowed_hostnames` says which Git hosts a session's repositories can be on, but the server connects only to a host's public addresses unless the host also appears in `git.private_hostnames`. That second setting names the hostnames from `git.allowed_hostnames` that resolve to a private address.

Its entries are written without a port, so the team adds `git.example.com` there and leaves `git.example.com:8443` in the allowed list. `git.private_hostnames` is file-only and has no environment variable: it belongs in the YAML settings file, which on Kubernetes is the `server.config` value of the server Helm chart. The servers then need a restart.